A solo developer inherits a climbing-gym membership app whose Claude Haiku 4.5 calls are scattered across dozens of files. She wants to know how much work a move to Claude Haiku 5.5 would be before she lets anything change.

Claude can survey the project for her through the `/claude-api` command. This form reports the breaking changes and leaves the code alone:

```text
/claude-api list what breaks moving to claude-haiku-5-5. Don’t edit code.
```

Once she has read the list and is ready to proceed, a second form performs the migration on the existing project:

```text
/claude-api migrate this project to claude-haiku-5-5
```

Both name `claude-haiku-5-5`, the Claude API model ID for Claude Haiku 5.5. The changes for Messages API code differ from the process for Claude Managed Agents, which have their own steps for moving an agent to a new model.